**Q: I asked Claude to send an enormous test log to my other Claude Code session on the same laptop, and the send was refused. Did at least the beginning of it get through?**

Nothing got through. With cross-session messaging, where Claude delivers text from one Claude Code session to another, same-machine messages have a size cap. Claude Code refuses a message to a session on this machine once its serialized form passes about a million characters, and nothing reaches the receiving session, not even a partial message.

The refusal names the exact sizes, so you can see how large the attempt was. The measurement applies to the serialized form of the message. Ask Claude to send something shorter, such as a summary of the failures the other session needs to know about.